Bill Pieroni, DXC Technology's Global AI, Strategy & Growth Executive, described insurance in Anthropic's case study as resting on two decisions. Underwriting is whether to take a risk and at what price; claims is what to pay and when. He said the pair drive 100% of the value the industry creates. By his estimate, 70% of these decisions depend on human judgment rather than structured rules, and an average carrier makes millions of them in less than an hour.